# Porting notes: behavior to preserve when you rewrite the Claude async tool loop

Teams often move Anthropic's Python async tool loop (Claude Messages API, on a model that supports async tools) into their own framework. The SDK's tool runner can't replace it, since it doesn't support async tools. Keep these five behaviors.

1. **The pass.** Inside `while True`, call `client.messages.create(model="claude-opus-5-6", max_tokens=1024, tools=tools, messages=messages)`, print `text` blocks, test `stop_reason`, then collect `tool_use` blocks.

2. **The hold limit.** This is how long a `wait` call may stay unanswered. Default it to 0. Raise it to `MAX_WAIT_SECONDS` (600, the same value as the wait tool's `max_wait_seconds`) only if `all(call.name == "wait" for call in calls)`. Apply `min(limit, timeout)` for every wait call with an integer `timeout_seconds`.

3. **The unconditional check.** `take_finished(limit)` collects the final results of finished background calls, called late results. Run it for every response with tool calls, including when the limit is 0. Ready results ride in the same `user` message, behind the first results.

4. **Storage last.** Save the response only when the hold has ended and all its calls have results, so that an error mid-hold can't strand a call:

```python
add_response(response.content)
add_results([*first_results, *late_results])
```

5. **The results tracker.** A dict keyed by `tool_use_id` remembers the latest results message. A non-empty response resets it. While it has entries, that message is removed and rebuilt:

```python
last_results: dict[str, ToolResultBlockParam] = {}


def add_response(content: list[ContentBlock]) -> None:
    if content:
        messages.append({"role": "assistant", "content": content})
        last_results.clear()


def add_results(results: list[ToolResultBlockParam]) -> None:
    if last_results:
        messages.pop()
    for result in results:
        last_results[result["tool_use_id"]] = result
    messages.append({"role": "user", "content": list(last_results.values())})
```